Sofia has a Claude model ID she wants to try in her iPad tutoring prototype, but autocomplete in Xcode 27 (beta) offers no constant for it. She'd rather not wait for the next package release.

`ClaudeForFoundationModels`, the beta Swift package that runs Claude through Apple's Foundation Models framework, lets her construct a `ClaudeModel` for an ID that isn't compiled in yet. She supplies the ID and declares what the model accepts:

```swift
let model = ClaudeModel(
  id: "claude-experimental-x",
  capabilities: .init(effortLevels: [.low, .high], structuredOutput: true)
)
ClaudeLanguageModel(name: model, auth: auth)
```

Sofia swaps in her own ID, and `auth` is her credential. This example declares the `low` and `high` effort levels plus structured output. The declaration should match the real model, because the package uses it to decide which request fields to send, and sending a field a model rejects is a hard error.